# How to recover from a dropped stream with the SDK message thread helper

Message threads (beta) let a Claude API conversation live briefly on the server, so that continue requests carry only new messages after an initial create request. When you stream turns through the SDK thread helper, for example with `thread.stream(...)` in Python, a stream can end mid-response. The helper then holds on to the completed blocks plus whatever text arrived, and it makes no retry of its own. Work through these steps.

1. **Check whether a refusal appeared.** If you stopped reading after the stream showed `stop_reason: "refusal"`, the helper handles the turn as a refusal. It discards the turn, takes back the messages given to that call, and starts a new thread next time from the conversation before the refused turn.
2. **Check for a strict tool or a JSON output format.** If the request used either, don't run the tool calls from the partial response. Start a new thread with a create request that omits the response and ends with your last message.
3. **To resend the interrupted turn,** call `send()` with no messages:

   ```python
   thread.send()
   ```

   The method is `Send()` in Go and C#, and `send_message()` in Ruby.
4. **To carry on from the partial output,** send your next message. That turn goes out as a new create request holding the full conversation. Where the kept part finishes with tool calls, and step 2 didn't apply, your message must answer those calls.

The empty call in step 3 has a second use that involves no failure. When a response stops with `pause_turn`, calling `send()` without messages resumes it.